Pylon's Claude integration covers more than support issues. Its Claude Marketplace listing includes three tools for accounts on Pylon's customer support platform: `get_account`, `search_accounts`, and `update_account`. It also includes `get_contact` for retrieving contacts and `get_user` for retrieving users. Accounts therefore have get, search, and update tools, while contacts and users each have a single get tool.